**Q: I'm using Claude to help with a Windows app built on Zoom's Meeting SDK. Is there anything in Anthropic's plugin repos that explains which C++ callbacks I have to write?**

Yes. The partner-built Zoom plugin in Anthropic's `knowledge-work-plugins` GitHub repository (`anthropics/knowledge-work-plugins`) includes a document titled "Virtual Method Implementation Guide" for the Zoom Meeting SDK on Windows. Within the plugin it sits at `skills/meeting-sdk/windows/references/interface-methods.md`, under the `partner-built/zoom-plugin` directory. The guide shows how to find the methods that the SDK's interface classes require and how to implement them correctly. It also gives complete method lists for two interfaces, `IAuthServiceEvent` and `IMeetingServiceEvent`. The Zoom plugin as a whole is a Claude plugin for planning, building and debugging Zoom integrations.